# Decision guide: does my seat include Claude Code?

Whether a member of an organization can use Claude Code, the terminal tool for Claude models, depends on the plan and sometimes on the seat type that the member holds. Find your plan below.

| Plan | Seats that include Claude Code | Action |
|---|---|---|
| Team | Every seat | None. Consider a Premium seat for a heavier workload, since it offers more usage. |
| New or self-serve Enterprise | The single Enterprise seat | None. There is nothing extra to buy. |
| Older Enterprise with Chat and Chat + Claude Code seats | Chat + Claude Code (usage-based billing) | Confirm that you hold this seat type. |
| Older Enterprise with Standard and Premium seats | Premium (seat-based billing) | Confirm that you hold this seat type. |

**The word "Premium" plays two roles.** On a Team plan, a Premium seat is about volume: Claude Code is already on every seat, and Premium adds usage. On an older Enterprise plan with Standard and Premium seats, Premium is the seat type on which Claude Code is available.

**If an older Enterprise seat lacks Claude Code,** ask an Owner of the organization. Owners can purchase Chat + Claude Code or Premium seats, or reassign existing ones, in Organization settings > Organization.

**If the plan is a HIPAA-ready Enterprise plan,** treat inclusion and coverage as separate questions. Claude Code is part of the seat. It is not covered under the HIPAA-ready offering.